**Porting log: one Bedrock utility rewritten in Ruby, PHP and Go**

The utility in this illustrative log does two jobs against Amazon Bedrock: it lists the available models, following Anthropic's example for that task, and it sends a prompt to Claude Opus 4.6 on the `bedrock-runtime` endpoint.

One constraint shapes the installs. Claude models numbered 4.6 or lower don't accept API version `2026-10-21` on Bedrock, yet the newest Anthropic SDK sends it by default, and a 400 error can result. Code that calls these models through the SDK should remain on its present SDK version, pinned so that no later install moves it forward.

*Ruby, the original.* The Gemfile limits `anthropic` to the last major version before `2026-10-21`. The third gem, AWS's Bedrock client, is there for the listing job, and its name is easy to confuse with the second:

```ruby
gem "anthropic", "~> 1.0"
gem "aws-sdk-bedrockruntime"
gem "aws-sdk-bedrock"
```

*PHP, the first port.* A single Composer command brings in the Anthropic SDK below 1.0 together with AWS's PHP SDK:

```bash
composer require "anthropic-ai/sdk:<1.0" aws/aws-sdk-php
```

*Go, the second port.* The first line fetches the Bedrock package of Anthropic's Go SDK. The second fetches AWS's Bedrock client, which the listing example requires:

```bash
go get github.com/anthropics/anthropic-sdk-go/bedrock
go get github.com/aws/aws-sdk-go-v2/service/bedrock
```

Both Go paths end in `bedrock`, but they come from different owners and neither replaces the other.

*Ports still to do.* The extra client for listing models is `@aws-sdk/client-bedrock` in TypeScript, `software.amazon.awssdk:bedrock` in Java and `AWSSDK.Bedrock` in C#.